**What `name` do I give the browser tool when I declare it? I assumed every entry in `tools` needs one.**

This entry takes none. To enable the browser use tool on the Claude API, add one entry of type `browser_toolset_20260801`, without a `name`, to the `tools` array of a Messages API request. With the Python SDK:

```python
client = anthropic.Anthropic()

response = client.messages.create(
    model="claude-opus-5-6",
    max_tokens=2048,
    tools=[{"type": "browser_toolset_20260801"}],
    messages=[
        {
            "role": "user",
            "content": "Open example.com/docs and find the pricing link.",
        }
    ],
)
print(response)
```

Names appear later, in the response. Each `tool_use` block that Claude returns names one of the toolset's individual member tools, such as `navigate`. Your application runs those calls in its own browser.